At a university press on Claude Enterprise, the Owner, Alan, is tired of sending screenshots of the plugin list to Femi, who coordinates the editors' tools. Femi isn't an Owner but needs to look at the list herself, and perhaps to change it later.

A custom role handles this. On Claude Enterprise, members whose custom role includes viewing or managing the organization's libraries can open the plugin settings for claude.ai and Cowork in **Organization settings**. The permission is the **Libraries** row in the roles editor at **Organization settings > Roles**.

The level matters. With a role that only views libraries, Femi sees the plugin settings without the **Add** menu or **Add plugins** button and without the availability settings. To add plugins or change availability, her role has to include managing libraries. The role labeled **Admin** in the members list doesn't include these settings.